**I was surprised that a colleague detached our on-call Bundle while Claude Tag was in read-only mode. Then I tried to mark a different Bundle as on-call and was blocked. What's the rule?**

Both results match the rules. While read-only mode is on, two kinds of Claude Tag Bundle are exempt from the attachment limits: the on-call Bundle and a channel's own Bundle. People can attach, detach, and delete these wherever they're attached.

Changing a Bundle's on-call status is a separate action, and it is refused in both directions. Nobody can manually turn a Bundle into the on-call Bundle or turn it back into a normal one, organization owners included. The Claude Tag API that these rules belong to is in beta and restricted to Claude Enterprise organizations.